**Breaking down usage and cost by claude.ai Project from C#**

A developer who wants to see usage or cost per claude.ai Project, or to narrow a report to a Project tag, relies on features that reached the Anthropic C# SDK on 2026-12-10. That day's release let the usage and cost reports be both filtered and grouped by Project and by Project tag, and it brought Project tag support to the Admin API. The version number of that release was 13.20.0.